The entity-compliance skill in Anthropic's corporate-legal plugin instructs Claude to begin by loading the `## Entity Management` part of the practice profile, which holds the entity table, jurisdictions and registered agent:

```
~/.claude/plugins/config/claude-for-legal/corporate-legal/CLAUDE.md
```

Claude is then told to read and write the tracker file here:

```
~/.claude/plugins/config/claude-for-legal/corporate-legal/entities/compliance-tracker.yaml
```

After any update, the instructions call for showing a summary of changes and the next action.